**How should our own workers be laid out once a self-hosted Claude Managed Agents server takes real traffic?**

Use one container per session. Something like a spawn script starts a container for each session, and `ant beta:worker run` runs inside it. A single worker process that handles every session's tools is only for a local experiment.

The setup follows the one for self-hosted sandboxes, with three changes:

1. Leave the environment key (`ANTHROPIC_ENVIRONMENT_KEY`) out of the session's container.
2. Give the container the work item's secret instead, a credential that the server accepts for that session alone.
3. Set `ANTHROPIC_BASE_URL` to a server address that is reachable from inside the container.

The container's image must also meet the custom sandbox image requirements for packages, shell settings, and wrapper scripts.